A beekeeper who codes on weekends built a Claude-powered assistant that reads hive inspection notes. She wants to raise its eval score through repeated rounds of changes, but she assumes she must first write a long configuration file, so she keeps postponing the work.

The eval hill-climbing workflow for Claude apps (`/claude-api hillclimb`) runs an eval, changes the app and reruns it. It keeps both the loop's state and the report's configuration in one file, `_state.json`. Only the split ids are required there: `train_ids`, the cases whose transcripts are read while iterating, and `test_ids`, the cases used to measure the final gain. A file this small meets the requirement:

```json
{ "train_ids": ["case_01", "case_02"], "test_ids": ["case_03"] }
```

Fields such as `goal`, `best`, `metrics`, `perf_fields` and `prices` are all optional, so she can leave them out until she needs them.